**I'm calling vault and environment methods for Managed Agents from the Python SDK and never set a beta header. Did I miss a step?**

Nothing is missing. Claude Managed Agents is in beta and requires the `managed-agents-2026-04-01` beta header, but the SDK adds it for you on every call in these four groups:

```text
client.beta.agents.*
client.beta.environments.*
client.beta.sessions.*
client.beta.vaults.*
```

Vault and environment calls are covered in the same way as agent and session calls. The automatic part comes from the SDK, while the requirement comes from Managed Agents itself, so a request made with cURL has to carry the header explicitly.